Suppose a customer's next message is waiting, but Claude's last response on a Claude API message thread (beta) stopped with `stop_reason: "pause_turn"`. Hold the message, since the API refuses new `user` messages during a paused turn. Resume first with a continue request whose `previous_message_id` is the paused response's `id`. Requests that enable Resumable Messages (beta) are an exception, with their own steps after `max_tokens`, `server_timeout` or `pause_turn`. Otherwise the resuming request carries an empty list: `"messages": []`.